The `source` object of a plain text document tells the Claude API what kind of content it is receiving and supplies that content. For use with citations, the feature that returns the passages behind Claude's claims, it has three keys: `type` is `"text"`, `media_type` is `"text/plain"`, and `data` is the document's text. In Python it appears inside a document block like this:

```python
{
    "type": "document",
    "source": {
        "type": "text",
        "media_type": "text/plain",
        "data": "The grass is green. The sky is blue.",
    },
    "citations": {"enabled": True},
}
```